Circleback, the Claude-powered meeting intelligence platform, has meeting processing pipelines and agentic search among its capabilities. The pipelines take conversations and turn them into clear, actionable outcomes. The agentic search helps teams locate specific information anywhere in their entire meeting history. Anthropic's case study on Circleback describes both features as part of how the platform delivers meeting intelligence.